# Six misconceptions about `eager_input_streaming`

The `eager_input_streaming` field on a Claude API tool definition controls fine-grained tool streaming, which sends tool input to the client as Claude writes it, skipping server-side buffering and JSON validation. These beliefs about it are wrong.

**"Every tool definition must include the field."** It is optional. A tool without it gets standard buffered streaming, where the API collects and validates each parameter value before sending it on.

**"Leaving it out always means buffered."** One exception exists: a request that sends the `fine-grained-tool-streaming-2025-05-14` beta header turns fine-grained streaming on for tools with no value set.

**"It needs new event handlers."** The fragments come through the streaming messages events that standard tool use already uses, and joining them yields the full input. What differs is that the joined text might not be valid JSON.

**"It makes every tool stream in small, steady pieces."** A strict tool can deliver its input in bigger parts, or in one go at the end of the call, even with fine-grained streaming enabled.

**"Once the stream ends, a strict tool call is safe to execute."** The block for a strict tool call can remain open with truncated input. Execute the tool only if the stop reason, the value that says why the response ended, is `tool_use`. An open block must also be kept out of the next request.

**"The feature is excluded from zero data retention."** Fine-grained tool streaming is ZDR eligible, subject to the restrictions that apply to Covered Models.